Lena is a QA tester who has been handed a Model Context Protocol (MCP) server for booking meeting rooms. The developer's demo went perfectly, but every call in it used tidy, complete input, one request at a time. She needs a list of what to try next.

The MCP Inspector's recommended workflow has a step for testing the edges, which follows exploration in the web client. It covers:

- **Invalid inputs**, such as a value that a tool should reject.
- **Missing required prompt arguments**, where one of the server's prompts is requested without an argument it needs.
- **Concurrent calls**, where several requests overlap.

If the server is reached over HTTP, Lena also tests both protocol eras, `legacy` (the default) and `modern`. In each case she checks that the errors are as intentional as the successes, then has the findings locked in as CI assertions with the Inspector's CLI.